The build for a greenhouse-monitoring service fails with three unresolved class names. The developer wrote Java code that sets up a cloud workspace for an AI agent, then guessed at import paths, trying a different package for each class.

All three belong to one package. In the Anthropic Java SDK, the classes used to create a Claude Managed Agents environment (a beta feature of the SDK, reached through `client.beta().environments()`) are imported from `com.anthropic.models.beta.environments`:

```java
import com.anthropic.models.beta.environments.BetaCloudConfigParams;
import com.anthropic.models.beta.environments.BetaLimitedNetworkParams;
import com.anthropic.models.beta.environments.EnvironmentCreateParams;
```

`EnvironmentCreateParams` is in that beta package even though its name lacks the `Beta` prefix. It holds the name and config passed to `client.beta().environments().create(...)`. `BetaCloudConfigParams` supplies the cloud config, and `BetaLimitedNetworkParams` goes inside it as the limited networking setting.